Anime and other forms of entertainment were the planned next areas for one company's use of Claude, which had so far been applied to manga. The wider aim was to break down language barriers in entertainment with AI. Anthropic's case study records these as plans, and the company that held them was the manga startup Orange.